Supporting material goes at the end of an earnings update report, each piece under its own condition. Quarterly model detail for the income statement, cash flow and balance sheet appears when there is room. Key Q&A excerpts and management quotes from the call may be added. A comparison with competitors, including what it implies for market share, depends on peers having reported. Chart 11 compares peers and Chart 12 adds further supporting charts. The earnings-analysis skill of the earnings-reviewer plugin (anthropics/financial-services) calls these pages, 11-12, the optional Appendix.